**Continue with Claude** is the choice that a dialog box in Claude presents when a person adds a connector, either from its listing or from a suggestion in a chat. It belongs to signing in with Claude (beta). The connector's authorization server, which handles the connector's login, then signs the person in with Claude and creates their account. The person returns to Claude with the connector connected. The dialog box stays off until the developer asks Anthropic to turn it on, and some people never see it.